The COO of a pet supply chain has drafted a three-year roadmap and worries that staff will tune out long before any results arrive. Anthropic's Enterprise AI Transformation Guide for Retail recommends a shorter horizon for early proof: demonstrate quick wins in 30-60 days rather than asking for multi-year faith. The guide lists this among its ways of addressing skepticism about AI. It considers that skepticism legitimate, since retail professionals have lived through technology projects that promised to ease their work and added burden instead. Applying the advice, the COO would make sure staff can see something working within 30-60 days, so their support does not depend on trusting a result years away.